A podcast research assistant works through an episode's background over a full afternoon. Its developer deletes the oldest messages by hand when the conversation grows too long, and also wants Claude to keep going while a slow custom transcription tool runs.

Compaction and context editing are the Claude Platform features for managing a long conversation. Both are in beta on the first-party Claude API, Claude Platform on AWS, Amazon Bedrock, Google Cloud Vertex AI and Microsoft Foundry. On Bedrock, Claude Fable 5.2 and Claude Mythos 5.2 are not listed for on-demand, background or keep-tail compaction, so the assistant should not count on those with either model there.

For the slow tool, async tools are generally available on all five platforms. They work for custom tools only, which covers the developer's own transcription tool. The developer should confirm that the chosen model supports them.